An associate at a buyout fund is reviewing a colleague's deal workbook, and the projected investor returns look higher than she can explain. She needs a list of the places where this kind of deal model goes wrong.

Anthropic's anthropics/financial-services repository has one in the audit-xls skill of its earnings-reviewer plugin. At model scope, the whole-workbook audit, the skill names five bugs specific to an LBO (leveraged buyout) model:

1. Debt paydown doesn't match the cash sweep mechanics, the use of spare cash to repay debt.
2. PIK (payment-in-kind) interest isn't accruing to principal.
3. Management rollover isn't reflected in returns.
4. The exit multiple is applied to the wrong EBITDA, a choice between LTM (last twelve months) and NTM (next twelve months).
5. Fees or expenses aren't deducted from Day 1 equity.

These checks apply once the model type has been identified as LBO.